A fitness-equipment company is releasing a new training mode with a large ad campaign behind it. Leila, its product lawyer, expects the general review to turn up at least one issue that deserves more than a paragraph, and she also wants the ad copy examined properly.

The launch-review skill in the product-legal plugin of Anthropic's claude-for-legal repository ends with two handoffs that cover these cases. When a launch has substantial marketing, it hands off to the marketing-claims-review skill. The marketing plan, if there is one, is among the inputs that launch-review collects. When a finding needs depth, it hands off to the feature-risk-assessment skill. Each handoff has its own condition, so a launch with little marketing and no finding that needs depth meets neither. Leila's release would meet the first, and the second if such a finding appears.